**Sign-in flows that Claude Code halts or cannot begin**

A sign-in in Claude Code can fail to start because of a bad server address (`This server's URL is missing or not a valid URL, so sign-in can't start`). Claude Code can also decline a token endpoint that is not https (`Refusing to send credentials to non-https token endpoint`), halt a request (`Stopped an OAuth request`), or flag a mismatched issuer (`Issuer mismatch in authorization response (RFC 9207)`). The category for each of these messages is authentication.